**Q: With the Common Room contact-research skill, will every profile Claude writes have the same sections, with blanks where nothing was found?**

No. The contact-research skill, part of the partner-built Common Room plugin in Anthropic's `anthropics/knowledge-work-plugins` GitHub repository, gives Claude this rule for its profile output: "Include only sections data was returned for; omit the rest." If Common Room returns no website visit data for a person, the profile has no Website Visits section, and the same goes for any other section with nothing behind it. Two contacts researched in the same session can therefore get profiles of different lengths, depending on what Common Room's data held for each of them.